**Q: To get the Q2 payment, the tax-season-organizer example just divides the year's estimated tax by four, correct?**

It doesn't. In the quarterly estimate example of the tax-season-organizer skill (Anthropic's Small Business plugin), the total estimated annual liability is self-employment tax plus federal income tax. Payments already made are subtracted from that total, and the remainder is divided by the number of remaining quarters, which is 3 when estimating Q2.

```
SE tax + federal = USD 20,064 + USD 29,033 = USD 49,097
Payments made (Q1):    −USD 2,000
Remaining:              USD 47,097 ÷ 3 remaining quarters = USD 15,699 per quarter
```

The fictional sole proprietor in the example is told her Q2 payment is about USD 15,700.